Did Claude think on this request, and if so, where did it go wrong? On the Claude API, the first question is settled by the response you already have: look through `content` for blocks of type `thinking` and check `usage.output_tokens_details.thinking_tokens`. The second question takes a repeat request. Send the same prompt with the thinking `display` value `"summarized"`, then read the reasoning for the point where Claude misunderstood it.